An "evergreen estate map," as Anthropic's Michael Moore describes it in December 2026, is a complete, current map of an organization's assets. It includes anything an attacker could target, use to get in or use to move laterally, covering network and operational technology (OT) devices as well as servers and workstations. For each asset it records what it is, who owns it, what it does, what data it holds and how it connects to everything else. For OT, Moore points to the asset inventory guidance from CISA and its partners as a good place to start.